**Q: I used Claude Design a while ago at claude.ai/design. That's still where I go for it, isn't it?**

No. The standalone Claude Design site at claude.ai/design closed on December 14, 2026. The closure applied to that separate site, and the product itself continues. Claude Design is now available in any conversation with Claude, including in Claude Code and the Artifacts tab, and all of its features, such as on-canvas editing, come with it.

If you had work on the standalone site, Anthropic's Claude Design product page points to instructions on how to move it.